The example deploy-rollout triage reference in Anthropic's On-Call Kit, whose content is fictional and meant to be replaced by each team, sets two escalation levels. Deploys blocked fleet-wide, or a regression actively hurting users, count as page-severity per `ONCALL.md`. One service's deploy being stuck, when a workaround exists, calls for a business-hours ping to the service owner.